**`mcp_servers` entry shape**

`mcp_servers` is a Claude Office add-in manifest key holding a JSON array of customer-hosted MCP servers that the add-in connects to directly. Each entry has the shape `{url, label, headers?, discover?}`. When `headers` is present, the entry uses static auth; when it is absent, the add-in triggers OAuth discovery. The `url` and `headers` values can interpolate other config keys through templates such as `{{gateway_url}}` and `{{gateway_token}}`:

```json
[{"url":"{{gateway_url}}/deepwiki/mcp","label":"DeepWiki","headers":{"Authorization":"Bearer {{gateway_token}}"}}]
```